**When two Claude Code processes refresh a login at once**

A login refresh in Claude Code can run into another Claude Code process that is already refreshing the same login, or that exited before it finished. Claude Code treats this as an authentication error and words it in one of two ways. One is `Failed to refresh OAuth token: another Claude Code process is refreshing it or exited mid-refresh`. The other is `Could not refresh your login because another Claude Code process is refreshing it`.